**Q: I copied my project to a new path and Claude Code now reports `is a leftover worktree`. I always just delete the folder and rerun with the same name. That works here too, right?**

Not reliably after a copy. For `is a leftover worktree` and for `belongs to a different repository`, the fix is to pass a different worktree name:

```bash
claude --worktree feature-auth-2
```

Removing the worktree directory and retrying the same name is an option only when two conditions hold: the directory has no work you want to keep, and you didn't copy or move the project. Since you copied yours, retrying the same name can fail with an `is already checked out` error, so pick a new name.